A drone-survey company analyzes large roof photos and runs slow measurement jobs as async tools. It wants to know what happens if a backup model can't handle either one.

In server-side fallback (beta on the Claude API, header `server-side-fallback-2026-07-01`), the answer depends on the form of the `fallbacks` field. Default routing, chosen with `"default"`, works around the mismatch. It skips any model without async tools support, and for images sent with `"oversized_image": "error"` it drops a model that would resize the image.

A named list is stricter. When the request uses async tools, every model in the list must support them. Images marked `"oversized_image": "error"` are checked up front against each listed model, and the target size given in the error fits all of them. The company can therefore shrink its photo to that size once.